**Q: The call that lists our Safety Cases returns 404. I assume that just means we have zero cases?**

Don't read it that way. Treat a 404 on a request to list Safety Cases as a reason to review your access setup. The Safety Cases API guidance is the same whether the list request fails with 401, 403, or 404: take the "Get access" instructions and compare your setup with every step in them.

Other status codes have different fixes. If every Safety Cases API request returns 400, confirm that the Compliance API is on and that you send the `anthropic-version` header. If the response is a 429 or 503, retry the request later.